**Decision guide: what should invoke Claude, and where should it run?**

Reactive maintenance waits on people, so alerts can be missed, tickets can sit in the backlog and post-mortem actions may never reach the codebase. Stage 6: Maintain in Claude Academy's AI-native SDLC playbook replaces the wait with a trigger: a ticket, a channel message, a schedule or a breach of a control band (the range around a metric's normal level). Claude then diagnoses, acts only through gated routes and writes its findings as intent.md for people to triage and review.

For a loop that monitors a metric, two choices remain.

**The trigger layer**
- a scheduled workflow in GitHub or GitLab
- a webhook from the existing monitoring stack
- a cron job inside the network

**The runtime**

| Need | Choice |
|---|---|
| A step on a CI runner | Claude Code, run non-interactively |
| A service that receives webhooks | The Agent SDK, in a sandboxed container |

Claude runs stateless in both cases, which lets a loop begin and end with nobody starting it. Either choice also requires read access to the repository and a metrics store that the detection script can query, such as Prometheus, the CI system's API or an equivalent.

The playbook's example uses a schedule. Each hour a job runs the detection script, which prints a result in which sigma is the standard deviation:

```json
{"tier": "3sigma", "rule": "reading above 3 sigma", "reading": 1.9, "mean": 0.2, "sigma": 0.02}
```

The job finds that tier in bands.yaml, the tier config, and starts Claude with the matching tools or routes. The 3σ tier maps to propose, whose allowlist contains `gh pr create` plus the single command that triggers the pre-approved runbook.